**Same input, very different reach**

Reviewing a pull request at a coworking space network, a developer notices two new rules that each list nothing but a hostname. One permits Claude to contact a room sensor API, and the other forbids a file drop site. He assumes they cover the same traffic in opposite directions.

They don't. Both are domain entries in a Claude Tag Bundle, and the two types have different defaults:

- An allow entry covers only `GET`, `HEAD`, and `OPTIONS` requests on port 443.
- A block entry matches every port, method, and path.

So the permitting rule is narrow and the forbidding rule is broad. Even so, a block entry doesn't stop every way of reaching the host; opening a page with Claude's fetch tool is one example. He notes both points in the review, along with the Claude Tag API's status: beta, for Claude Enterprise organizations only.